**`product` values in Claude organization analytics**

The `product` field in Claude API organization analytics rows identifies the product that produced a row's activity. Its values are the canonical Cost & Usage product names: `chat`, `claude_code`, `cowork`, `office_agent` and `chat_cowork_unified`, the last standing for Chat and Cowork unified. For a row whose product is `office_agent`, the per-surface breakdown is in that row's `office_metrics`. Some endpoints return only a subset of the five names. On `/plugins`, for instance, only `cowork`, `claude_code` and `chat_cowork_unified` occur.